**Q: Bad credit token: does it kill the fallback retry in the Claude SDK middleware?**

No. A refusal can come with a credit token when the `fallback-credit-2026-07-01` beta is sent, and the client-side refusal fallback middleware (in beta) passes that token along on its retry to the fallback model. It sends the token with `mode: "best_effort"`. Under that mode, a token that fails does not make the retry fail.

Retries can still return errors for unrelated reasons. An effort level or `speed` that the fallback model doesn't support, for example, produces that model's 400 error regardless of the token's mode.